**In Create session, is there a separate place for picking an MCP tunnel? I can't spot one.**

Tunnels share the regular server dropdown. In the Claude Console's Create session dialog box for Claude Managed Agents, choose **Create new agent**, go to **MCP servers**, and click **MCP server**. A card appears. Open its **Select a server** dropdown menu, and tunnels are at the top of the list.

A tunnel has to meet two conditions to be listed: it belongs to the currently selected workspace, and it has an active CA certificate. If yours is absent, check the workspace picker in the sidebar and the **Certificates** section of the tunnel's detail page. MCP tunnels on Claude Platform are in research preview.